**`jwtVerify` and `createRemoteJWKSet` in the TypeScript MCP authorization example**

`jwtVerify`, from the `jose` library, validates access tokens in the TypeScript Model Context Protocol (MCP) authorization example for protocol version 2026-07-28. It checks a token's signature, issuer, audience and lifetime. The keys come from `createRemoteJWKSet`, which builds a key set from the `jwks_uri` in the authorization server's metadata. The call allows only RS256, requires the `exp` claim and sets `clockTolerance` to 30.

```typescript
const jwks = createRemoteJWKSet(new URL(String(oauthMetadata.jwks_uri)));

const { payload } = await jwtVerify(token, jwks, {
  algorithms: ["RS256"],
  issuer: ISSUER,
  audience: MCP_SERVER_URL.href,
  requiredClaims: ["exp"],
  clockTolerance: 30,
});
```